**Q: Claude Opus 4.5 produced a thinking block when my test message was just "thanks!" Is something broken? And is this kind of thinking billed specially?**

Nothing is broken. If your Messages API request sets `thinking` to `"enabled"` with `budget_tokens`, you are using extended thinking, the deprecated fixed-budget mode. In that mode Claude Opus 4.5 thinks at the start of each assistant turn, whether the request is difficult or trivial. As for billing, it gets no special treatment: it works as it does for all Claude thinking. The same is true of thinking blocks, summaries and signatures, which follow the general thinking rules.